To reproduce a login bug, a developer at a karaoke-queue startup edits her laptop's hosts file so that the production address points at her own machine. She avoids registering a local address because she assumes it would send the live product back to Anthropic for approval.

The trick is unnecessary. A live OAuth app for Sign in with Claude, which is in beta, accepts new redirect URIs (the addresses the browser returns to after sign-in) on `localhost`, `127.0.0.1`, or `[::1]`. Adding one requires no domain proof and starts no review.

One exception applies while a review is already running. Any redirect URI change then needs the app's homepage on a proven domain, and that includes a local URI. The local address itself still needs no proof.